A coffee roaster is scheduling next month's posts. One blend comes back from her online store with no price attached. It appeared in a post some weeks ago, so she figures the old number could be reused.

The social-content-engine skill in Anthropic's small-business plugin tells Claude to handle this differently. If a Shopify price is missing, Claude is to say so and ask the owner. It is told not to fall back to the last price seen in an earlier session. The skill gives two linked reasons: prices change, and the content calendar is long-lived, so an old figure may no longer be right. It also regards a wrong price in a public post as the most expensive error it can make. For the roaster, the result is a direct question about what the blend costs now.